**Retrieving shared URLs outside Cowork's egress permissions**

A URL that the user has shared, or one that appears in search results, can be fetched in Claude Cowork by a tool that the organization's network egress permissions don't govern. That tool has its own boundary: it operates on the server side and goes no further than those two categories of URL. Its name is web fetch.